**Beta headers for compacting a message thread**

*Q: Headers needed for auto-compaction on Claude message threads? Create request only, or all of them?*

Two beta headers, on all of them: `message-threads-2026-08-12` for the thread and `compact-2026-01-12` for threshold compaction. The `compact_20260112` edit in `context_management` travels with them, beginning with the create request and repeated on each later request of the thread.

```json
{
  "context_management": {
    "edits": [{ "type": "compact_20260112", "pause_after_compaction": true }]
  }
}
```

The Messages API treats these as fixed fields of the thread, so every request carries identical values. If you set a `trigger` (the input token count at which the summary is written), its value is fixed too. On a thread, the edit also needs `pause_after_compaction` set to `true` and no `instructions`; other forms return a 400 error.